A release manager browsing the On-Call Kit repository (anthropics/oncall-kit) came across a list of timestamped production deploys. One line tied a release to the start of an incident's errors, and she wondered whether she could cite it as something that had really happened.

She could not. The file, `test-fixtures/corpus/releases-feed.md`, is a test fixture, meaning sample data kept for testing, and its heading says so:

```
# #releases feed (FICTIONAL — test fixture, excerpt)
```

It is an excerpt of a mock #releases channel feed. Its entries cover deploys, a release, a config change, a node image bump and a forward-fix, in lines such as these:

```
[2026-05-16 21:55] deploy: merge-coordinator v2.31 → prod
[2026-06-17 23:30] node image bump: gpu-pool → v2026.06c
```

The dates, versions and PR numbers in the feed are fictional and describe no real events.